When should an AI save its work into a shared memory? The Dazzer plugin for Claude answers that capture belongs at each boundary: the point where a decision settles, a fact settles, a correction settles, or a task finishes. Its rule for those moments includes confirming what the Dazzer memory already holds and saving what it does not yet hold. That timing rule is the skill called capturing-what-settles.